A plugin upload can collide with a name that the marketplace already contains, and the existing plugin may belong to someone else. Before adding versions to it, look up the plugin given in `error.details.plugin_id` and check its `created_by` value, which is `null` if no creator was recorded. Add versions there only when it is the one you meant to update. Pick another name when it is not, or when the error has no `plugin_id`. The Claude Enterprise Plugins API reports this collision with status `409` and the code `plugin_name_taken`:

```json
{
  "type": "error",
  "error": {
    "type": "invalid_request_error",
    "message": "...",
    "details": {
      "error_code": "plugin_name_taken",
      "plugin_id": "plugin_01Hq3vX8kZcN2mB7pR4tY9wL"
    }
  },
  "request_id": "req_018EeWyXxfu5pfWkrYcMdjWG"
}
```